**Exercise with answers: converting a Ruby `create` call to streaming**

*Task.* A Ruby application asks the Claude API for a product description. A teammate tried to make the reply stream by adding one argument, using the Anthropic Ruby SDK:

```ruby
client.messages.create(
  model: :"claude-opus-5-6",
  max_tokens: 64000,
  messages: [{ role: "user", content: "Describe a ceramic teapot" }],
  stream: true
)
```

1. What happens when this runs?
2. Rewrite it so that it streams.
3. Adapt the rewrite for a request that uses beta features.

*Answer 1.* The call raises `ArgumentError`. The Ruby SDK does not accept `stream: true` on `client.messages.create`; `client.messages.stream` is the way to stream.

*Answer 2.* Change the method name and drop the `stream: true` argument. The usual message parameters stay as they were, with the model given as a symbol:

```ruby
stream = client.messages.stream(
  model: :"claude-opus-5-6",
  max_tokens: 64000,
  messages: [{ role: "user", content: "Describe a ceramic teapot" }]
)
```

*Answer 3.* Call the method on `client.beta.messages` and pass `betas:`. Here `betas` is an array listing the beta features that the request uses:

```ruby
stream = client.beta.messages.stream(
  model: :"claude-opus-5-6",
  max_tokens: 64000,
  messages: [{ role: "user", content: "Describe a ceramic teapot" }],
  betas: betas
)
```

Because `client.beta.messages.stream` has the same helpers as `client.messages.stream`, code that reads the result with `stream.text` or `stream.accumulated_message` calls the same helpers on either stream.